**To keep sessions from hanging, I wrote a handler that approves every pending tool call. Reasonable?**

It stops the hanging, but it removes the control. In Claude Managed Agents (beta), a client that allows every call without showing it to a person is the same as `always_allow`. Each paused call should be reviewed before you allow it. The underlying problem is real: a session paused for approval waits indefinitely, so an unattended session needs a client that either answers paused calls or interrupts the session. Interrupting is the option when nobody is available to review. In a session with async tools the effect of a pause is narrower, because a call waiting for approval doesn't stop the agent's other work.